**Q: We gave our Docker Compose project its own name when we installed self-hosted Claude Managed Agents. Does that change any of the rollback commands?**

The commands stay the same, but the terminal needs one more variable. Export your custom project name as `COMPOSE_PROJECT_NAME` in the terminal where you run Compose commands. With a project named `my-stack`, for example:

```bash
export COMPOSE_PROJECT_NAME=my-stack
```

Set it before you run `docker compose down` or `docker compose up --build -d` in a redeploy, and also when you later turn idle cleanup back on. The step applies only to stacks with a custom name. While you're there, run `unset ANTHROPIC_BASE_URL ANTHROPIC_API_KEY ANTHROPIC_AUTH_TOKEN`, and set `COMPOSE_FILE` if you use extra Compose files.